# Events and metrics export when Code Mode won't start

Exporting events and metrics through OpenTelemetry can continue alongside Claude Code's experimental Code Mode (tool calls made from JavaScript) once you update Claude Code and satisfy the telemetry settings requirement. Without an update, the route to Code Mode is to go without the export: unset `ENABLE_BETA_TRACING_DETAILED` and `CLAUDE_CODE_ENABLE_TELEMETRY`, if that is acceptable for your work. These are the fixes for the startup reason `OpenTelemetry is on`.